Shift-clicking to select several tracks fails in a podcast studio's automation, where Claude drives a desktop audio editor. The developer's click handler ignores the text field and also crashes when no position arrives. Both inputs have defined meanings in the beta computer toolset of the Claude TypeScript SDK. In the `left_click` method of a `BetaAbstractComputerToolset20260801` subclass, `input.coordinate` is `[x, y]`, or null or undefined when the click should land at the current cursor. `input.text` is a modifier key to hold during the click, such as "shift".

```typescript
protected override async left_click(
  ctx: BetaToolsetCallContext,
  input: BetaComputerLeftClickInput
): Promise<void> {
  await this.display.click(input.coordinate, input.text);
}
```

The developer's own `this.display` wrapper has to handle the missing coordinate and hold the modifier. No success message is needed: the method returns nothing, and Claude reads "Clicked."